`BetaConfirmContext` describes a pending call in the beta browser toolset of Anthropic's SDKs, and your `confirm` approval callable receives it. Python imports it from `anthropic.tools.browser`. Its `member` is the action name, `input` holds the call's input (convert it with `.to_dict()`), and `tab_url` is the page address, which can be `None`. The TypeScript type comes from `@anthropic-ai/sdk/helpers/beta/toolsets` and exposes `member`, `input` and `tabURL`, the last of which can be `undefined`.

```python
from anthropic.tools.browser import BetaConfirmContext

def confirm(context: BetaConfirmContext) -> bool:
    if context.member != "file_upload":
        return True
    return context.tab_url is not None  # refuse uploads on a tab with no URL
```